**How to expose only part of a remote MCP server to Claude in Python**

Suppose a remote MCP server hosts many tools and an application wants Claude to use just a few. The MCP connector (beta) on the Messages API handles this in the request itself.

**1. Get the unrestricted call working.** For a server at `https://example/sse`, the Python SDK call is:

```python
client.beta.messages.create(
    model="claude-opus-5-6", max_tokens=1024,
    betas=["mcp-client-2025-11-20"],
    mcp_servers=[{"type": "url", "url": "https://example/sse", "name": "example-mcp"}],
    tools=[{"type": "mcp_toolset", "mcp_server_name": "example-mcp"}],
    messages=[...],
)
```

The object in `mcp_servers` is the connection definition. It carries `type` (set to `"url"`), `url` and `name`, and it accepts an optional `authorization_token`, which this call leaves out.

**2. Settle on the server name.** Claude Opus 5.6 and Claude Sonnet 5.6 can answer with a 400 when the name is unsuitable. Keep it short and restrict it to ASCII letters, digits, hyphens and underscores. `example-mcp` qualifies, while a name containing a space or an accented letter does not. The same string appears as `mcp_server_name` in the `mcp_toolset` entry, so a rename touches both places.

**3. Turn the default off.** Add `default_config` to the toolset entry. Its values apply to every tool on the server:

```python
tools=[{
    "type": "mcp_toolset",
    "mcp_server_name": "example-mcp",
    "default_config": {"enabled": False},
}]
```

This setting, `{"enabled": false}` in JSON, is allowlist mode.

**4. Override the tools that Claude should have.** The toolset's `configs` field takes per-tool overrides, with each tool's name as the key. Both `default_config` and `configs` are optional.